Students on a secure-coding course sometimes see a canned "please rephrase" message, which the developer shows whenever `claude-opus-5-5` declines a question. He would prefer that they get a real answer.

On Claude Platform, a fallback model can take over a request that another model refused. Anthropic's Fallback models reference says which models can do so, so check it before choosing one. The handover can happen through server-side fallback, client-side fallback with SDK middleware, or your own retry. This Python client sends a refused fast mode request to Claude Opus 4.8 at standard speed:

```python
from anthropic import Anthropic, BetaRefusalFallbackMiddleware

client = Anthropic(
    middleware=[
        BetaRefusalFallbackMiddleware([{"model": "claude-opus-4-8", "speed": None}]),
    ],
)

response = client.beta.messages.create(
    model="claude-opus-5-5",
    max_tokens=1024,
    speed="fast",
    messages=[{"role": "user", "content": "How do I prevent buffer overflows in C?"}],
)
print("Served by", response.model)
```

The `None` removes `speed` from the retry, and `response.model` names the model that served the request.